A grants team at a state arts council is starting up again after a long pause, and its director asks Mei, the tenant administrator, when the team's old Claude organization can be used. The organization was deactivated, and its billing account has since been retired.

Mei checks the Readiness page in the Claude for Government tenant admin portal, at **Settings > Readiness**. Deactivated organizations appear there with their reactivation status.

The retired billing account adds a prerequisite. An organization whose billing account is retired must be assigned a new billing account by Anthropic before it can be reactivated. Reactivating an organization is also something only Anthropic can do. Mei contacts her Anthropic representative about both steps and tells the director that the new billing account has to come first.